Operating expenses projected from gross profit rather than from revenue head the list of common cash flow mistakes in a discounted cash flow build. Other frequent problems are a tax rate that is inconsistent from one year to the next, miscalculated changes in working capital, errors in net operating profit after tax (NOPAT), and depreciation and amortization (D&A) or capital expenditure (CapEx) percentages that do not fit the business model. The dcf-model skill in Anthropic's anthropics/financial-services repository collects these five as its "Cash Flow Projection Errors."